# Seeing every role an organization has

Priyanka has taken over as IT administrator at a logistics firm, and her predecessor left no notes. She wants a script that shows all the roles defined in the company's organization.

The Claude Compliance API has an endpoint for this, called List Compliance Roles. It is a GET request, and its path names one organization:

```
GET /v1/compliance/organizations/{org_uuid}/roles
```

The part in braces, `org_uuid`, is a placeholder. Priyanka replaces it with the identifier of her organization, and the call lists that organization's roles. The path stops at `/roles` and carries no role identifier, which suits her case, since she has no particular role in mind yet. The related endpoints for a single role and for a role's permissions both extend this path with a `role_id`.